**Decision guide: does a conversion request fit the 3D CAD Converter plugin?**

3D CAD Converter is a Claude marketplace plugin through which an AI agent converts 3D and CAD (computer-aided design) files. The questions below check a request against what the plugin's listing states.

**1. Is the machine a Windows PC?** The listing presents the plugin as a way to use 3D CAD Converter on a Windows PC from an AI agent. It also says that the plugin runs locally on the user's files.

**2. Is the format among those covered?** The overall description names seven formats: STEP, IGES, STL, OBJ, FBX, glTF and 3MF. It extends the scope to other 3D/CAD files as well, so a format missing from those seven is not necessarily excluded.

**3. Does the request match the stated use of contenta-cad?** The plugin includes a component called contenta-cad, and its description says to use it when the user asks to convert STEP, IGES or BREP to STL, OBJ, 3MF, glTF/GLB, FBX, PLY or other formats. This wording adds BREP as a source, and GLB and PLY as targets, to the formats named in the overall description.

**Example.** A user on a Windows PC asks an agent to turn an IGES file into an STL file. The platform matches, IGES is a named source and STL is a named target, so the request fits the described use of contenta-cad. That component performs conversions with `cadconvert`, the 3D CAD Converter command-line tool. A request to convert BREP to PLY would match in the same way.